Five strings make up the allowed values for a plugin marketplace's source in the Claude API's beta Plugin Marketplaces reference, which covers the endpoints under `/v1/organizations/plugin_marketplaces`. A value must be one of the following:

```
"directory"
"github"
"gitlab"
"manual"
"public_git"
```

The type that holds one of these five values is named `BetaPluginMarketplaceSource`, titled Beta Plugin Marketplace Source in the reference.